An associate handling several separate engagements wants a subscription contract reviewed with the notes for one of them, and wants to know where the results will be saved.

The saas-msa-review skill, in the commercial-legal plugin of Anthropic's claude-for-legal repository, covers this when matter workspaces are enabled in the practice-level CLAUDE.md. It tells Claude to load the active matter's `matter.md` for matter-specific context and overrides, and to write outputs to that matter's folder:

```
~/.claude/plugins/config/claude-for-legal/commercial-legal/matters/<matter-slug>/
```

Here `<matter-slug>` stands for the matter's slug. The skill also sets a boundary: Claude must never read another matter's files unless `Cross-matter context` is `on`. With that setting not on, the associate's review does not draw on the files of her other matters.